The Post-Build Event in the Zoom plugin's Visual Studio configuration for the Zoom Video SDK for Windows consists of two `xcopy` commands, entered at Build Events → Post-Build Event → Command Line. The first copies the SDK binaries to the output folder, and the second copies the project's `config.json` there:

```cmd
xcopy /Y /D "$(SolutionDir)SDK\bin\*.*" "$(OutDir)"
xcopy /Y /D "$(ProjectDir)config.json" "$(OutDir)"
```